Can a developer try an app with test users, release it, edit it, or remove it altogether? Each of those steps is possible for Linked billing in Claude Platform OAuth, where a developer adds test users, publishes the app, and changes or deletes it. One caution applies to every step. Anthropic provides Claude Platform OAuth as a Beta Service (prerelease software) that might not be fit for production, and its endpoints, its parameters, and the way it behaves can change during the beta.